# Runbook: odd behavior in a long agent request that uses strict tools

**Scope.** This runbook is for agents on the Claude API whose tools set `strict: true`, the flag that makes tool inputs follow each tool's `input_schema`. All three symptoms below can trace back to one event: a strict call that failed to match its schema, or that named a client tool the request never listed.

**Symptom 1: the visible output looks small compared with the output token limit it used up.**
After such a call, thinking that is left out of the response can still be counted toward the output token limit. Adding up only the returned content can therefore understate usage. A related sign is that thinking blocks stop appearing, because the response might include no more of them.

**Symptom 2: compaction or tool result clearing didn't fire when expected.**
Both compaction at a token threshold and tool result clearing might stay idle after the mismatched call until your next request. Check whether they run on the following request before you change their configuration.

**Symptom 3: the stop reason is `schema_enforcement_failed`.**
This outcome is rare. When it happens:

1. Throw away the response.
2. Execute none of its tool calls, including those that appear well formed.

**First check in every case.** Compare the tools that your agent expects Claude to call with the `tools` list in the request, since a call naming an unlisted client tool counts as a mismatch just as a schema violation does. The strict guarantees, an `input` that follows the schema and a valid `name`, hold when the stop reason is `tool_use`.